**My review pipeline already dedupes and ranks findings. Does Claude Sonnet 5 need to be told?**

*We run a finder call first, then dedupe, then rank. I've never mentioned the later stages in the finder prompt, since they're downstream plumbing.*

Tell it. When a code-review harness includes a separate stage for verification, deduplication, or ranking, the prompt should say explicitly that Claude Sonnet 5's job at the finding stage is coverage and not filtering. Coverage here means surfacing every issue, including uncertain or low-severity ones. Wording from the recommended prompt does this:

```text
Your goal here is coverage: it is better to surface a finding that later gets filtered out than to silently drop a real bug.
```

This matters because Claude Sonnet 5 might withhold findings it judges below a stated bar.